**Staging passed with zero 400s even though we trim old tool results. Safe to copy the service into a customer's fresh cloud account?**

The staging result promises nothing about that account. Preserved thinking on the Claude API includes a prefix check: the conversation before a replayed `thinking` block must be unchanged. With `prefix_mismatch_behavior` unset, edits to earlier history can go unnoticed, and one error-free result says nothing about later requests, including ones moved to a new organization or cloud account. A harness (the code assembling your requests) in that state can start returning 400s. There are two remedies: stop making the edits, or set `prefix_mismatch_behavior` explicitly, to `"error"` or to `"drop_block"`, which needs `adaptive` thinking.